**One rate from the first token to the millionth**

A Claude Code conversation that grows toward the 1M token context window limit pays the same per-token rate near the end of that window as near the start when it runs in the high-speed configuration toggled by `/fast`. That rate is above what standard speed costs, which is the tradeoff for lower latency. This higher but uniform rate is fast mode pricing, and it holds over the entire window.